**When I resume a stopped reply on a thread, which settings does the resume use: the thread's or those of the call that stopped?**

Those of the call that stopped. With message threads (beta) in the Anthropic TypeScript SDK, where resuming needs `resumption` enabled and the `resumption-2026-10-08` beta, that call's params and `headers`, credentials included, carry over to the resume. They are overridden only if you pass new ones, `update()` them, or change them with a tool runner's `setMessagesParams()`. Room for change is small, because the API rejects a resume that changes most params.

Two details catch people. New `headers` replace all of the call's headers, so they are not merged. And the call's `fallback_credit_token` and its other request options, such as `signal`, don't carry over.